Someone who already automates members and workspaces with an `sk-ant-admin...` key might reach for that key when registering end customers too. On the Claude API that is the wrong choice. Customer registration calls for a developer-level credential: either a Developer API key or a `workspace:developer`-scoped token. The owner can be a human or a service account, provided it holds the developer role or one above it. This requirement covers the `/v1/user_profiles` endpoints, which create the `uprof_` profiles used to attribute requests.